An account manager at a consultancy can bring Claude into internal calls, but not into calls with clients. He assumes meeting support was partly switched off and asks the IT lead to check the history.

Claude Meetings has more than one organization setting, and the Compliance API feed (`GET /v1/compliance/activities`) logs them separately in the `updates` array of `ClaudeOrganizationSettingsUpdated` activities. The type `claude_meetings_enabled` records changes to the Claude Meetings setting itself, which allows members to add Claude to their meetings. The type `claude_meetings_external_guests_enabled` records changes to the setting that allows Claude to join meetings attended by people from outside the organization.

Since client calls include outsiders, the IT lead should look first for the second type and see whether `current_value` became `false`. Both `current_value` and `previous_value` are optional booleans that can be null.